Field inspectors for a wind farm operator ask an assistant to analyze turbine sensor logs, then pick up the same conversation the next morning. The developer writes the history to disk as the last line of the loop, so sessions that crash are never stored.

For async tools on the Claude Messages API, the time to save `messages` is right after the cleanup code ends the running calls, even if the loop failed. By then the history holds the final results that the loop never sent and a `failed` result for each stopped call. In Python:

```python
try:
    run_loop()
finally:
    end_running_calls()
    save_conversation(messages)
```

All three functions belong to the application: `run_loop` talks to the API, `end_running_calls` performs the cleanup without sending a request, and `save_conversation` stands for the app's storage code. Anthropic's tutorial program has no such save step. It exits and discards `messages`.